**I just enabled a federation rule for a workspace and `workspace_name` came back null. Did I pass the wrong workspace ID?**

A null there is expected and says nothing about your ID. In the Claude API's `FederationRuleWorkspace` object, `workspace_name` is the workspace's display name, and it is populated when listing. The response of the enable call, Add Federation Rule Workspace (`POST /v1/organizations/federation_rules/{federation_rule_id}/workspaces`), leaves it null. To confirm which workspace the rule was enabled for, read `workspace_id` in the same response, which holds the workspace's tagged ID. Code that shows display names shouldn't take them from the enable response, and it should declare `workspace_name` as string or null.